**I'm reading material from the Claude 3 days. How did people steer the start of a reply and keep it short back then?**

Two techniques appear in the evaluation set of the Claude Cookbook guide "Retrieval augmented generation" (July 2, 2024), which was written for Claude 3-era models. To guide Claude's response, you could pre-fill it, meaning you supplied text yourself in the `content` field of an `assistant` message. To get a short response, you could use the `max_tokens` parameter, which limits the length of the output.

Pre-filling shaped what the response looked like, while `max_tokens` capped how long it ran. That description dates from the Claude 3 period and isn't a statement about how later models behave.